**Claude memory tool (`memory_20250818`): a client-side tool**

The memory tool, type `memory_20250818`, is a client-side tool in the Claude API. Claude issues the tool calls, and the developer's application executes them and controls where the files are stored. In the Python SDK, a request enables it through the `tools` parameter:

```python
tools=[{"type": "memory_20250818", "name": "memory"}]
```

Because the application touches the storage itself, it must always validate the paths Claude sends, to prevent directory traversal attacks. The Claude Cookbook tutorial for Claude Sonnet 4.6 (May 22, 2025) described memory as a beta feature.